# The reach of one `ant apply` run

A common first guess is that `ant apply` touches exactly the files typed after it. The command, part of Anthropic's `ant` CLI (version 2.18.0 or later, since earlier versions can refuse some agents and deployments), syncs Claude Managed Agents resources such as agents, environments and deployments from files in a repository. Its plan, the list of creations and updates printed before anything changes, draws on more than the arguments.

**Arguments.** A file argument contributes that file. A directory argument, including `.`, is walked to any depth, and everything in it that resembles a resource is applied. A conda `environment.yml`, a Kubernetes `deployments/` folder, a Claude Code plugin, or unread files in a cloned repository can all be swept in. Naming specific files avoids this.

**References.** Whatever the passed files point to is applied as well, in dependency order, with IDs filled in by the tool.

**Tracked resources.** The plan also covers everything already recorded in `claude-lock.json`, so it can create or change resources that the command line never mentioned.

That lock file records each resource's ID, and it is how a second run updates the same resources instead of duplicating them. The first run writes it in the current directory, which should be the repository root, and it gets committed. Resources made in the Console, with `ant beta:agents create` or through an SDK cannot be adopted: a file describing one creates a second copy.

To see the full reach without changing anything:

```sh
ant apply --dry-run -v agents/summarizer.md environments/cloud.yaml
```

At a terminal, a run without `--dry-run` asks for confirmation. In a shell with no terminal, such as a coding agent's, it prints the plan and exits, and it applies only with `--yes`. That flag stands for the owner's approval of a dry-run plan they have reviewed.